A reviewer reading agent code may search for the string `managed-agents-2026-04-01`, find nothing, and suspect a missing beta opt-in. If the code reaches Claude Managed Agents (beta) through the SDK or the `ant` CLI, nothing is missing. Both set the beta header on the developer's behalf, which meets the rule that every request to a Managed Agents endpoint carries one. The absence would matter in raw HTTP requests, where the developer supplies the `anthropic-beta` header.